**`userPluginUploadsEnabled`, `skillCreationEnabled`, and `scheduledTasksEnabled` on import**

These three settings each keep one kind of data out of an import in Claude Desktop on third-party (3P) when set to `false`. `userPluginUploadsEnabled` covers uploaded plugins, `skillCreationEnabled` covers saved skills, and `scheduledTasksEnabled` covers scheduled tasks. When plugins, skills, or scheduled tasks do come in from another device's export file, after the user confirms that the file is their own, they stay off until the user turns them on.